**I maintain an MCP server and want it to ship skills to Claude Code users, not just tools. What do I have to implement?**

Implement the Skills extension. It is an extension to the Model Context Protocol (MCP) that defines how servers list their skills and how they deliver them, and its overview is at https://modelcontextprotocol.io/extensions/skills/overview. On the Claude Code side, the feature is called Skills over MCP, which lets a server provide skills alongside its tools.

Your users need a recent enough client: Claude Code v2.1.331 or later for MCP skills, and v2.1.347 or later when the skills come from a claude.ai connector. Servers that users add themselves and servers bundled in plugins can provide skills as well.